With server-side fallback, the Claude API handles the retry of a refused request itself, running it again on another model. The feature is in beta (`server-side-fallback-2026-07-01`) on the Claude API and on Claude Models on Google Cloud (Anthropic managed), for models such as `claude-opus-5-5`, `claude-sonnet-5-6` and `claude-fable-5-2`. A refusal from a safety classifier is its only trigger, and the request has to include the `fallbacks` field:

```json
{
  "model": "claude-opus-5-5",
  "fallbacks": "default"
}
```

This fragment shows only the two relevant fields. With `"default"`, the category of the refusal selects the next model, and some categories have no fallback, so the refusal stands.